**Shortest retention period, and how months are counted, on Claude Enterprise**

*Q: Two quick ones about Claude Enterprise retention. Can I set it to a week? And if I pick three months, is that calendar months?*

A: A week is too short. The minimum custom data retention period for chats and projects on a Claude Enterprise plan is 30 days.

Months are not calendar months either. Each month is counted as exactly 30 days, so a three-month retention period equals 90 days regardless of which months it spans. By the same rule, six months comes to 180 days. Count in 30-day blocks when you estimate a deletion date, because data past its retention period is permanently deleted and cannot be recovered.